**Getting a stopped Python container to upload its memory changes**

Stopping a self-hosted Claude Managed Agents (beta) session container should not lose the agent's edits to an attached memory store. The upload happens when the Python worker's task is cancelled, whereas a killed worker performs no teardown. The entrypoint therefore has three steps: wrap `handle_item()` in a task, route SIGINT and SIGTERM to that task's `cancel` method, and await it while suppressing `asyncio.CancelledError`. The routing step is done with the event loop's `add_signal_handler`.

```python
async with AsyncAnthropic() as client:
    task = asyncio.create_task(EnvironmentWorker(client, workdir="/workspace").handle_item())
    loop = asyncio.get_running_loop()
    loop.add_signal_handler(signal.SIGINT, task.cancel)
    loop.add_signal_handler(signal.SIGTERM, task.cancel)
    with contextlib.suppress(asyncio.CancelledError):
        await task
```